Identity provider-issued assertions in Enterprise Managed Auth, which are JWTs signed by a customer's own identity provider, work with Okta today. Claude connector developers who accept them should still build for any identity provider. Each workspace's administrators should be able to register their own issuer URL, and registration shouldn't be limited to Okta domains. Issuer URLs can include a path. The feature is available on Claude Team and Enterprise plans.